A command-line debugging tool should print a running log while it reads a repository: what it learned, which tool it calls, and any plain reply. Progress updates, Claude's short notes between tool calls, provide the first part. The display setting is in beta on the Messages API, so the Python SDK call goes through `client.beta.messages.create`, here with `claude-opus-5-5`. The variables `tools` and `messages` hold the tool definitions and conversation.

```python
client = anthropic.Anthropic()

response = client.beta.messages.create(
    model="claude-opus-5-5",
    max_tokens=16000,
    thinking={"type": "adaptive", "display": "updates"},
    betas=["thinking-display-updates-2026-08-18"],
    system="Before each tool call, say what you found and what comes next.",
    tools=tools,
    messages=messages,
)

for block in response.content:
    match block.type:
        case "thinking" if block.thinking:
            print(f"Update: {block.thinking}")
        case "tool_use":
            print(f"Tool call: {block.name}")
        case "text":
            print(block.text)
```

The loop prints `block.thinking` only for thinking blocks with text, `block.name` for tool calls and `block.text` for text blocks.